**`Organization.Invites.New` and `Organization.Invites.Get` (Anthropic Go SDK)**

`client.Organization.Invites.New` creates an organization invite in the Anthropic Go SDK. It takes an `anthropic.OrganizationInviteNewParams` body and calls POST /v1/organizations/invites. `client.Organization.Invites.Get` fetches one invite by its ID through GET /v1/organizations/invites/{invite_id}. The two methods share a return type, `*anthropic.OrganizationInvite`, paired with an error.

```go
client.Organization.Invites.New(ctx context.Context, body anthropic.OrganizationInviteNewParams) (*anthropic.OrganizationInvite, error)
client.Organization.Invites.Get(ctx context.Context, inviteID string) (*anthropic.OrganizationInvite, error)
```